Showing where sources disagree and listing what could not be read are two of the things Claude does under one plugin in the Claude marketplace, going by that plugin's listing. The material comes either from the user's own links or from sources that Claude locates itself, and Claude reads the text of the PDFs and web pages that matter most. This plugin is Research Report Writer.